For years, recruiters wrote to Amara so often that she never planned her next step as a data engineer. The messages have slowed, and she wonders whether a talk could simply tell her what to do.

The description of "DRI-ing Your Career", a webinar listed on claude.com for October 13, 2026, addresses that shift. It argues: "Your career is yours. It always was - but when the market was hot, it didn't seem like you needed to think about it. Now you do." DRI means Directly Responsible Individual, the role the session asks people to take for their own careers.

Amara should not expect a prescription. The description says the topic is personal, so there are no clear answers. The speakers, whose views are their own and not Anthropic's, instead promise structures and prompts to help attendees figure out what makes sense for them.